Halfway through a long refactoring session, Tomasz edits the instruction file in his `billing` folder and expects Claude Code to be told about the change. No announcement comes.

The file is a nested `AGENTS.md`, attached by Claude Code's agents-md mod when a file under that directory was read. The mod's attachment is not registered in the loop's read-file state, the engine's record of files that have been read. Two things follow. A change to the file mid-session is not re-announced. And after a compaction, the engine does not restore it among the recently read files.

The plugin covers the second case itself: it attaches the file again at the next `Read` under that directory, because compaction starts its once-per-loop count over. This applies in `claude-md-or-agents-md` (the default) and `claude-md-and-agents-md`.